**Asking Claude for a table, a list, or another non-schema format**

Some responses need a particular layout that isn't JSON following a schema, such as a table or a numbered list. Claude Opus 5.6 and other models outside the Claude 4.5 and earlier group reject a prefill, the final `assistant` message that could set such a layout. Write out the format you want in words instead, and send that description as the system prompt, which in the Messages API is the request's `system` field. Schema-following JSON is the job of structured outputs.